# Troubleshooting `ClaudeAgentOptions` in the Python Agent SDK

## A run fails with `CLIJSONDecodeError`

One cause is message size. The SDK raises this error when a single message from the Claude Code CLI is longer than `max_buffer_size`. The limit is measured in characters, and leaving the option at `None` means 1,048,576. Set a larger integer if your workload produces longer messages.

## Nothing arrives at the stream given to `debug_stderr`

That option is deprecated, and the SDK ignores whatever value it holds. To see the CLI's stderr output, pass a function to `stderr`, whose type is `Callable[[str], None] | None` and whose default is `None`.

```python
from claude_agent_sdk import ClaudeAgentOptions


def log_cli(text: str) -> None:
    print(f"[cli] {text}")


options = ClaudeAgentOptions(stderr=log_cli, max_buffer_size=4_194_304)
```

## A variable passed in `env` ends up with a different value

The `env` dict (`dict[str, str]`, empty by default) is layered on top of the process environment that the CLI inherits, so it wins over inherited values. An `env` block in a settings file, however, can override what you passed. Check the settings files that the session loads. The same dict is where `CLAUDE_AGENT_SDK_CLIENT_APP` goes when you want your app identified in the User-Agent header.

## The `can_use_tool` callback never runs for a tool

`can_use_tool` is a tool permission callback (type `CanUseTool`, default `None`), and it fires only when the permission flow falls through to a prompt. If `allowed_tools`, an allow rule, or `permission_mode` has already auto-approved a call, the callback is skipped. Remove the tools that you want to gate from `allowed_tools`, then review the allow rules and the mode. The actions that no mode auto-approves are an exception: an allow rule does not pre-approve them.